Claude Slides offers three ways to change a deck after Claude has built it. You can edit the slides yourself by hand, leave a comment for Claude, or ask for the change in the conversation beside the deck. Changes save as you make them, which is why the deck has no Save button.